A regional sales director is choosing which existing customers to approach about buying more, and she notices that one contact's team has added several people recently. She wonders whether headcount says anything about spending. The Contact Signals Interpretation Guide in the partner-built Common Room plugin includes this case among its job/professional signals, as "Company expansion (new hires in their team)."

The guide's interpretation is "Budget may be available; expansion opportunity." The evidence it looks at is specific: new hires in the contact's own team. The budget reading is hedged, since the guide says budget may be available and does not say that it is. The director can put the account on her list of expansion opportunities on the strength of the hiring, while treating the budget as a possibility that is still unconfirmed.